**Q: We're thinking of moving our Claude Desktop on 3P users on Microsoft Foundry from device-code sign-in to browser sign-in. Will everybody have to log in again? And where is the token kept, anyway?**

The switch does not by itself prompt anyone to sign in again. After in-app Entra ID sign-in through either the device-code flow or the browser flow, the app stores the refresh token encrypted with the operating system's secure storage, which is Keychain on macOS and DPAPI on Windows. Both flows store the same token against the same app registration, so you can change `inferenceFoundryAuthFlow` between `device-code` and `browser` later. Users still see a **Sign in again** prompt if the stored refresh token expires or is revoked.